Before letting Claude work in a hospital scheduling app's repository, a tech lead named Grace wants to know what it could do to the team's branches. Might it rewrite history, or push to the main line while handling a pull request?

In the Claude Code GitHub Action (anthropics/claude-code-action), Claude only creates and pushes commits. It does not merge branches, rebase, force push or perform other destructive git operations. The action's FAQ lists two configured rules:

- Never push to branches other than where it was invoked, which means either its own branch or the PR branch.
- Never force push or perform destructive operations.

If a developer on Grace's team tags @claude on an open PR, the commits go to that PR's branch. Merging and rebasing remain jobs for the people on the team.